A café owner plans to frame a print above the counter and does not want regulars to glance at it and think a machine dashed it off. He asks what standard of finish is being attempted.

The canvas-design skill in Anthropic's anthropics/skills repository marks this point as critical. To achieve "human-crafted quality (not AI-generated)," Claude is told to create work that looks like it took countless hours, as though someone at the absolute top of their field labored over every detail with painstaking care. Composition, spacing, color choices and typography should all show expert-level craftsmanship.

The instruction includes a check as well. Claude is to double-check that nothing overlaps, that formatting is flawless and that every detail is perfect. The target is a piece that could be shown to people to prove expertise.